sjson syntax, from the library at github.com/tidwall/sjson, defines the path argument of `option.WithJSONSet(path, value)` in the Anthropic Go SDK. That request option adds an undocumented field to the JSON body of a Claude API request. With a dotted path the field lands inside a nested object, so the following sets `last_name` within the body's `data` object to "Doe":

```go
option.WithJSONSet("data.last_name", "Doe")
```